Narrower paths won't get you past a read-only credential, meaning one this API can read but not update or delete. Sharing any host with it inside the same Claude Tag Bundle is a conflict. Against other credentials, only an identical set of hosts and path prefixes conflicts, and ordering makes no difference. Both situations produce `409` from the beta Claude Tag API (Claude Enterprise organizations only). Permitted overlaps are settled by the order of precedence, which picks the credential that Claude Tag sends; a tie at the same level can't be steered.